**Why a field from a lower scope had no effect**

Imagine a Model Context Protocol (MCP) server defined at both project scope and user scope under one name, with a field set only in the user-scope entry. Claude Code makes a single connection, uses the project entry, and doesn't carry that field over. The reason is that Claude Code never combines fields from different scopes: it picks the complete entry from whichever source ranks highest. This rule is scope precedence.